Turning a single weekly sales report into a separate Monday briefing for each account executive is the task that Anthropic field marketer Adam Ward handed to Claude Code. He wanted each sales rep to get updates tailored to their own accounts. Ward told the story in a piece dated August 24, 2026, titled "How an Anthropic field marketer uses Claude Code to send weekly personalized updates to every sales rep."